Twenty-four tools, running alphabetically from `configure_report` to `upload_temporary_file`, appear on the Claude marketplace listing of one accounting plugin. Sorted by what their names refer to, ten concern records, five concern reports, three concern preferences, three concern attachments and files, and the last three concern notifications, a to-do list and support requests. The plugin that lists these 24 tools is QuickStart.